Volunteers at a bird observatory count migrating hawks, and an agent turns their tallies into charts. The one developer wants to throw out last autumn's runs but keep both the charts and a record of how they were made.

In Claude Managed Agents (beta), each run is a session, and deleting a session removes its history along with the files it produced. The order of steps matters:

1. Copy the session's events to your own logs with the events API.
2. Download the files you want to keep, in this case the charts.
3. Delete the session.

His cleanup also has to skip anything still at work, because a session in the `running` state cannot be deleted.